`client.beta.vaults.create` is the Python SDK method that creates a vault in Claude Managed Agents (beta). A vault is the collection of credentials associated with an end user. It takes a `display_name` and, optionally, `metadata` for mapping the vault back to your own user records.

```python
vault = client.beta.vaults.create(
    display_name="Alice",
    metadata={"external_user_id": "usr_abc123"},
)
print(vault.id)  # "vlt_01ABC..."
```

The call returns the full record: `type` set to `"vault"`, plus `id`, `display_name`, `metadata`, `created_at`, `updated_at` and `archived_at`.